"Did it actually go through?" asks the manager of a developer who built a recycling firm's internal contamination-report tool and has just submitted a form to Anthropic. For the Enterprise Frontier Safeguards (EFS, in beta) application, the Verification Portal, Anthropic's application site, answers that on screen.

**In review** means the submission succeeded. The application's page then shows when to expect a decision, plus anything the firm has to answer or try again.

A message at submission that the organization isn't eligible yet means the portal didn't send the application. No decision follows, however long the firm waits.

A third case arises before any form is filled in. When a button such as **Set up organizations** or **Accept terms** stands in place of the application, the company is already eligible and moves directly to the Finish setup step.